**The `account_deleted` activity type**

`account_deleted` is a Claude Compliance API activity type that records a user-initiated, self-service account deletion. It appears in the `data` array returned by `GET /v1/compliance/activities`. The record has no fields specific to the deletion. It carries only `type` (set to `account_deleted`), `actor`, `id`, `created_at`, `organization_id` and `organization_uuid`, with the last two being optional and nullable.